**`workspace_role` in service account workspace members**

`workspace_role` is a field on every entry returned by List Service Account Workspace Members, the beta Claude API endpoint at `GET /v1/organizations/workspaces/{workspace_id}/service_accounts`. It gives the role that the service account holds in the listed workspace. One example value is `workspace_admin`:

```json
"workspace_role": "workspace_admin"
```

The entries carrying this field are found in the `data` array of the response.